A firm's data specialist notices that one client's fund shows up in two systems and in a spreadsheet export. She expects duplicates or a silently chosen winner in the meeting document.

The position table in the `alts-brief` skill, part of Anthropic's Claude for Financial Advisors plugin, keeps such a fund to one row, whether the sources are platform reads or an export the advisor hands over. Where the sources fill a cell at different as-of dates, the cell carries each figure with its source and its own as-of date. Where they agree on a figure at the same as-of date, it is written once, with every source that gave it. There is one exception: if one source rounds a NAV (net asset value) that the other states in full, the cell shows each.